Marisol maintains an MCP server for a furniture warehouse, and the staff are tired of typing order details into chat. She wants them to get a form or a pick list directly inside the conversation.

The `build-mcp-app` skill (version 0.1.0) addresses this job. It belongs to the `mcp-server-dev` plugin in Anthropic's GitHub repository anthropics/claude-plugins-official, and it helps build an "MCP app": an MCP server with interactive UI widgets, such as forms, pickers, dashboards or confirmation dialogs, rendered inline in the conversation.

Order matters. The skill is meant for use after the `build-mcp-server` skill has settled the deployment model, or when the user already knows that they want widgets. Marisol's server already exists and she knows she wants a form, so she fits the second case. Someone who hasn't yet chosen between remote HTTP, MCPB and local stdio would start with `build-mcp-server`.